Halfway through a large migration in Claude Code, Priyanka, a platform engineer, notices one agent heading in the wrong direction. Her first instinct is to kill everything and begin again.

The `/workflows` progress view gives her finer control over a dynamic workflow, the background script that coordinates many subagents. With that agent selected while it is still running, `r` restarts it. Pressing `x` with an agent selected stops only that agent; pressing `x` when focus is on the run stops the entire workflow, so she checks where the focus sits first. If she wants everything to hold while she thinks, `p` pauses the run, and `p` again resumes it. When the migration turns out well, `s` saves the run's script as a command she can run later.